**`WORKER_PROMPT` in the Claude Cookbook**

`WORKER_PROMPT` is the template that every worker LLM receives in the Claude Cookbook's Python orchestrator-workers recipe. Three placeholders give the worker full context: `{original_task}` for the overall request, `{task_type}` for the style, and `{task_description}` for the guidelines. The template also tells the worker to put its content inside `<response>` tags.

```python
WORKER_PROMPT = """
Generate content based on:
Task: {original_task}
Style: {task_type}
Guidelines: {task_description}
Return your response in this format:
<response>
Your content here, maintaining the specified style and fully addressing requirements.
</response>
"""
```